**Our deploy pipeline takes about 40 minutes. Will the Connect workload wizard in the Claude Console throw away my Workload Identity Federation setup before the workload is live?**

Nothing is removed. The wizard first creates the federation issuer, the service account and the federation rule, and then it listens for 15 minutes for a successful token exchange. An exchange triggered from your workload during that time, meaning a swap of its identity provider JWT for an Anthropic access token, confirms that the setup works. With a 40-minute pipeline you will miss the window, but all three resources persist. Once the workload is deployed, open the federation rule's detail page and rerun the test from there.